**Where in the Enterprise Admin Console do I paste hooks and status line JSON for Claude Code?**

It depends on who should get them.

* To reach everyone, open **Organization settings > Products > Claude Code** and edit the JSON there.
* To reach one group, open **Organization settings > People > Permission policies**, select that group's policy, and find its JSON in the policy's **Claude Code** section.

In either place, add your `hooks` or `statusLine` keys to the JSON and click **Save changes**. This applies to organizations that manage Claude Code in the terminal from the Enterprise Admin Console, and the settings take effect on Claude Code 2.1.336 or later.